Tomás maintains the back end of a small travel booking site. He has never sent a request to Claude through Amazon Bedrock, and his questions are basic: how to connect, how to keep a conversation going over several messages, and how to show the reply while it is still being written.

He should start with "Working with the API", the first section after the introduction in the Claude Academy course Claude with Amazon Bedrock. Its lessons are Accessing the API, Making a request, Multi-Turn conversations, System prompts, Temperature, Streaming, Controlling model output and Structured data. The first two address connecting and sending a request, Multi-Turn conversations matches his second question, and Streaming matches his third. A quiz on working with the API closes the section.